Deployment values for a marathon timing service have one blank left, an identifier beginning with `fdrl_`. The engineer wiring a Claude agent to the private split-times MCP server expected to find it next to the other IDs.

That value is the federation rule ID used by programmatic access for MCP tunnels on Claude Platform (research preview), the mode in which the tunnel stack in your network authenticates through Workload Identity Federation. The rule is org-level and is not stored on the tunnel. It lives on the Workload identity page of the Claude Console, `platform.claude.com/keys/workload-identity`, which has two tabs that matter here:

- **Issuers**, where you register the OIDC issuer for your identity provider if the organization has none.
- **Rules** (`platform.claude.com/keys/workload-identity?tab=rules`), where you find the `fdrl_...` ID of the rule selected at creation.

The engineer opens **Rules** and copies the ID from there.